A product launch has wrapped up, and the program manager wants Claude's history for the #spring-launch Slack channel cleared while other teams keep working with Claude as usual.

In Claude Tag, Claude working in Slack on Team and Enterprise plans, the fitting control is removing the channel's scope, which is smaller than disconnecting the whole workspace. On the channel's page in the Claude Tag admin settings, open the ⋯ menu and choose `Remove this scope`, if the menu lists it. That deletes the channel's transcripts, memory, routines and published artifacts.

Some things remain. Notes that the channel's sessions saved to shared workspace memory, and transcripts in other channels, aren't deleted; disconnecting the workspace does delete those. The pages, tickets and pull requests Claude Tag created in connected tools survive both controls and must be cleaned up in those tools.